A florist asks her AI assistant how the shop is doing and gets back a tidy report with nothing flagged. A week later she learns that one figure was blank in her accounting tool, and the report had treated the blank as good news.

Anthropic's Small Business plugin for Claude, kept in the knowledge-work-plugins GitHub repository, names this failure in `small-business/shared/absent-is-not-zero.md`. The file calls it "the single most common way these skills produce a confident wrong answer." A field comes back empty, zero, truncated or untracked, and the skill (one of the plugin's task workflows) reads that as a fact about the business instead of a fact about the data. The answer is clean, confident, and wrong in the direction that hides the problem. The file calls that the worst direction, because nothing looks like it needs checking.